Tomás maintains a data pipeline. By day he uses Claude Code in auto mode and gets asked about reading files outside his project folders. He wants to know what saying no will cost him. By night he runs long scripted sessions whose transcripts grow very large.

Two improvements in Claude Code 2.1.310 apply. The first concerns the prompt that auto mode shows before the first read outside the working directories. That prompt now says when blocking those reads makes shell commands ask for permission, so Tomás sees the side effect before he chooses.

The second concerns non-interactive sessions, meaning runs with `-p` or through the Agent SDK. The release improved their memory use during compaction, when a conversation is replaced by a summary, in cases where the transcript file is very large.